**We follow the recommended wording when we answer `wait` calls, yet on Claude Fable 5 some replies still go missing. Did we misconfigure something?**

Not necessarily. With async tools on the Messages API, `wait` is the tool Claude calls while a slow result is pending, and your application answers it. Two measures help Claude's reply or report reach you: the recommended text in that answer, and a tool that sends the user a message, such as `send_to_user`. They improve the odds without guaranteeing delivery, since Claude can still write text and then call `wait`. On some models, that text can return as a `thinking` block that's empty at the default `thinking.display`.

Your model matters here: the recommended wait-answer text helps less on Claude Fable 5 than on the other models. Design the UI to tolerate an occasional missing report.